**Which Asana jobs Claude Code can handle**

Updating a goal, organizing users and teams, managing a project's sections or running a typeahead search are all Asana jobs that can be done from Claude Code. So are creating and managing tasks, tracking projects and updating their status, handling assignments, and searching across workspaces. These capabilities come from the Asana plugin, available in the Claude plugin marketplace.